**Tool results and thinking blocks are such different things. Does the Claude API clear them on different schedules?**

Both kinds of edit are applied in real time. Context editing, a beta feature of the Messages API, has two server-side strategies: tool use clearing (`clear_tool_uses_20250919`) and thinking clearing (`clear_thinking_20251015`). You can configure each one independently, and both take effect before the prompt reaches Claude. Real-time application is also the detail that accompanies the feature's data handling status. Context editing is eligible for zero data retention on `/v1/messages` requests that use `context_management`, and that eligibility comes with restrictions for Covered Models. Using either strategy requires the beta header `context-management-2025-06-27`.